**Will an unknown name in the `strictPluginOnlyCustomization` array break older Claude Code installs?**

*Our machines don't all update at once. If I add a surface name that an older client has never heard of, does the whole managed settings file get rejected?*

No. `strictPluginOnlyCustomization` is the Claude Code managed setting that blocks customizations from user and project sources, and its array names the surfaces to lock: `"skills"`, `"agents"`, `"hooks"` and `"mcp"`. When Claude Code meets a name in that array that it doesn't recognize, it ignores the name and doesn't fail the settings file. You can therefore add a new surface name before every client in your organization has updated. A misspelled name is unrecognized too, so check the spelling.